**Q: pr-review-crew hard gate: which App permissions, and where do the credentials go?**

The hard gate (`gate.yml`) in Anthropic's pr-review-crew quickstart has your own GitHub App set the approval check `review-crew / people`. Make the App with two permissions, checks write and pull requests read, and install it. Then store three values:

- The App's id goes in the secret `CREW_APP_ID`.
- The App's key goes in the secret `CREW_APP_KEY`.
- The App's slug goes in the variable `CREW_APP_SLUG`.

Both secrets belong to an environment named `crew-gate`, and only the default branch may be allowed to use that environment. The slug is a variable rather than a secret.